# Release timeline: a new model, Google files and scheduled tasks in Claude Desktop

Three Claude Desktop releases within five days affected people who write documents and schedule recurring work.

**2026-09-27, v2.9939.4.** The app added support for Claude Sonnet 5.5. This release bundled Claude Code 2.1.284 and listed no user-facing changes for Cowork or for third-party (3P) deployments.

**2026-09-29, v2.16120.0.** The Output picker in a new chat gained options to create a Google Doc, a Google Sheet or a Slides deck. The options depended on a connected Google Drive. Someone who wanted a budget as a Sheet could connect Drive, open a new chat and choose that format there. The release also fixed the Google pane showing "Owner unknown".

**2026-10-01, v2.19675.0.** Cowork changed the default approval mode for scheduled tasks that Claude creates on a user's behalf. They began to use "Automatically approve", so a run used its tools without asking first and paused only when something looked unsafe. Two limits applied:

- The organization had to allow that mode.
- Third-party deployments where tasks run on the user's computer were left out.

A user who asked Claude in Cowork to set up a weekly summary on this version, in an organization that allowed the mode and outside those third-party deployments, got a task that ran without routine approval prompts.